A conversation can vanish from Claude Desktop on Claude for Government even though a second import also contained it. This happens when a chat came in through both the web app import and a zip file import, and you removed the older of the two. Rerunning the remaining import brings the chat back, though rerunning the web app import leaves your web app projects duplicated. To tell which import is older, look under **Import history** in **Settings > Import & export**: it is the lower one.